Which workflows get "Claudified" first, how Claude is used for triage, and how planning rituals or standups are run were choices the Claude Code team did not decide centrally. Only a few core principles were mandated when it rolled out its new norms for agentic coding. According to Fiona Fung's talk at Code w/ Claude SF 2026, the remaining decisions went to the team's small sub-teams, called pods.